**Why edges from different documents have to meet at one node**

Suppose one document links an astronaut to Apollo 11 and another links the same astronaut to a place. Both edges first have to be pulled out of the text, and they connect only if the two mentions of the person end up as a single node. In the Claude Cookbook's knowledge graph construction guide, the first job belongs to extraction and the second to entity resolution. Together they are the precondition for multi-hop reasoning, which chains facts across documents.